**Server-side compaction and context editing: why they come first**

Server-side compaction and context editing are the Claude API's own tools for reducing conversation length, and they are the preferred choice on models with preserved thinking such as Claude Fable 5.1 and Sonnet 5.5+. The preserved-thinking check compares the conversation as the client sent it, so neither counts as an edit. After a threshold compaction block, the check on `messages` begins again from that block. The `system` prompt and `tools` get no such reset and remain checked.